# Rollout questions: which Claude Desktop version does a setting need?

An administrator whose devices run several Claude Desktop versions asks when three managed configuration settings can be deployed.

**When did the stream idle timeout become configurable?**
Release v1.44121.1 (2026-09-02) introduced it as the integer MDM key `inferenceStreamIdleTimeoutSec`. For a local file or bootstrap configuration, write it as JSON:

```json
{
  "inference": { "streamIdleTimeoutSec": "<integer>" },
  "claudeAiImport": { "automatic3pImport": true }
}
```

**What does `automatic3pImport` in that example do?**
It is a beta boolean from the same release, off (`false`) by default and independent of the `enabled` subfield. With the value `true` and `deploymentOrganizationUuid` set, Claude Desktop takes the third-party sessions that the computer stored before an organization ID was configured and copies them into the organization's session store. Each device does this a single time, in the background. The example alone does not trigger the copy, because the organization ID must be configured as well.

**Can `microsoftAuthBroker` be set to `required` right away?**
Only if every device runs v1.49585.0 (2026-09-08) or later, the release that added the value. Older versions read `required` as `disabled` and sign in to Microsoft 365 through the browser only. On supported versions, sign-in fails rather than falling back to the browser when the OS broker is unavailable. That broker is WAM on Windows and the Company Portal SSO extension on macOS. The refresh token therefore remains broker-held, and the connector clears the on-disk token cache from any earlier browser sign-in. Linux lacks a broker, so `required` is not supported on Linux.